**An HTTP 403 on a plain HTTP request**

If a session's plain HTTP request would have a saved credential attached, Claude Code's self-hosted Agent Proxy answers 403 and sends nothing onward to the destination host. Listing a host in a secrets file entry's `allowed_hosts` places no restriction on which port is used. The refusal comes from the transport, since the proxy sends saved credentials over TLS only.